Kenji maintains an internal HTTP wrapper for his logistics company and is adding a function that downloads the output of bulk Claude jobs. He wants to know which endpoint-specific headers the function should let callers pass.

The Claude API endpoint for this is Retrieve Message Batch results, `GET /v1/messages/batches/{message_batch_id}/results`. It accepts two headers, `anthropic-version` and `anthropic-workspace-id`. Both take string values and both are optional, so his wrapper can treat each as a parameter that may be left empty.

A call to `api.anthropic.com` that sets only the version header, alongside authentication, looks like this:

```bash
curl https://api.anthropic.com/v1/messages/batches/$MESSAGE_BATCH_ID/results \
    -H 'anthropic-version: 2026-10-21' \
    -H "Authorization: Bearer $ANTHROPIC_API_KEY"
```

A call through Claude Platform on AWS can add the second header as `-H "anthropic-workspace-id: $ANTHROPIC_AWS_WORKSPACE_ID"`.